"We finished Thursday" and "Can we do Thursday at 2" both name a day, but only the second one is trying to arrange a time. Anthropic's Small Business plugin uses these two phrases to show Claude that a mention of a date does not make an email a scheduling thread. The comparison is part of the guidance on spotting each kind of email in the plugin's inbox-manager skill.